**Where each new file goes in the email agent demo**

A new React component for the email agent demo in anthropics/claude-agent-sdk-demos belongs beside `ComponentRegistry.ts` in `client/components/custom/`. It does not go in `agent/custom_scripts/components/`, which is meant for component metadata. State templates go in `agent/custom_scripts/ui-states/`. Code that updates UI state lives in `agent/custom_scripts/actions/` or, like `task-extractor-listener.ts`, in `agent/custom_scripts/listeners/`. To read state update logs, look in `agent/custom_scripts/.logs/ui-states/`. Backend state management (`ui-state-manager.ts`) and backend component management (`component-manager.ts`) sit in `ccsdk/`.